The `SKILL.md` format is shared by two kinds of skills in Claude Managed Agents (beta). Custom skills, which are directories holding a `SKILL.md` file plus supporting files and are uploaded to a workspace, use it. Repository skills, which the platform discovers under `.claude/skills` in a GitHub repository mounted on a session, use the very same format.